The only in-house lawyer at a growing logistics firm, Marcus, hears that the company will soon hire in a second state. He wonders where his legal tooling records that, and which setting decides how cautious its flags are.

In the employment-legal plugin from Anthropic's anthropics/claude-for-legal repository, two parts of the practice profile, its saved settings, answer him. The jurisdictional footprint records the states and countries where employees work, whether the company is single-state or multi-state, and any upcoming expansion. It drives the plugin's state-specific supplement logic, so the planned hiring belongs there.

Risk posture is the second part. It is set to conservative, middle or aggressive, and it governs how three things are flagged: termination risk, restrictive covenant enforceability and leave accommodation. Marcus can view and change either setting by running `/employment-legal:customize`.